**The Anthropic account team's role in a Claude for Teachers rollout**

An Anthropic account team can help a US K-12 district with three matters when it sets up Claude for Teachers: procurement paperwork, security reviews, and multi-organization setups. This route applies to districts that work with such a team, and they reach out to their account contact. It is an addition to Claude Support, which remains the place for setup questions.